**Knowing when breakout rooms start or close on iOS**

To tell whether a Zoom meeting's breakout rooms have not yet started, have started or have closed, an iOS app reads one of three status values: `MobileRTCBreakoutRoomStatusNotStarted`, `MobileRTCBreakoutRoomStatusStarted` or `MobileRTCBreakoutRoomStatusClosed`. They are of type `MobileRTCBreakoutRoomStatus` and arrive through a delegate callback. In the Zoom plugin's reference for the iOS Meeting SDK, a class adopts `MobileRTCMeetingServiceDelegate` and implements `onMeetingBreakoutRoomStatusChanged:(MobileRTCBreakoutRoomStatus)status` to receive them.

```objc
@interface MyDelegate : NSObject <MobileRTCMeetingServiceDelegate>
@end
```